Mei is writing an onboarding guide for a team that uses Claude Code in three ways: typing to it in a terminal, through VS Code, and in scripts. Her draft says "accept the folder prompt on first run," but the script authors say they never see one.

The prompt is the workspace trust dialog, and where it appears depends on the kind of session. Claude Code shows it in interactive terminal sessions. The Claude Code VS Code extension asks for the same trust before it starts a session, in a dialog titled `Trust this folder in Claude Code?`. Sessions run with `claude -p` or through the SDK don't show the dialog.

Her guide should note that a missing dialog doesn't mean full trust. In a never-trusted folder, `claude -p` and SDK sessions don't use the `permissions.allow` rules in `.claude/settings.json`.